**Access ticket 1: reviewing a request for Claude Admin**

*Platform: Claude Models on Google Cloud (Anthropic managed), which controls access through Google Cloud IAM.*

**Request.** A team's invoice-summary service uploads documents, sends messages to Claude, and removes each document afterward. The team asked for `roles/claude.admin` "to be safe."

**Calls the service makes.**

| Call | Permission | Predefined roles that hold it |
| --- | --- | --- |
| `POST /v1/files` | `files.create` | Admin, User |
| `GET /v1/files` | `files.list` | Admin, User, Viewer |
| `GET /v1/files/{file_id}` | `files.get` | Admin, User, Viewer |
| `POST /v1/messages` | `messages.create` | Admin, User |
| `DELETE /v1/files/{file_id}` | `files.delete` | Admin, User |

**Reviewer's reasoning.** The three predefined roles stack. Claude Viewer (`roles/claude.viewer`) holds every `get` and `list` permission on workspace resources. Claude User (`roles/claude.user`) contains Viewer and all the remaining workspace-resource permissions. Claude Admin (`roles/claude.admin`) contains User and adds the permissions that are checked on the Anthropic organization.

Viewer falls short here, since it cannot send messages, upload files, or delete them. It would cover only the two `GET` rows, along with `GET /v1/files/{file_id}/content`, which `files.get` also authorizes.

Admin goes further than the service needs. What it adds over User is organization-level access such as `externalKeys.*` and `usageAnalytics.list`, which no other predefined role includes, and none of the five calls depends on it. Workspace permissions such as `messages.create`, `messages.countTokens`, and `environments.processWork` arrive with User already.

**Outcome.** Claude Admin is declined. Claude User is approved as the narrowest predefined role that includes `messages.create`, and it is to be granted on the Google Cloud project.